**Scheduled deployments need their own move**

A scheduled deployment, which starts Claude Managed Agents (beta) sessions on a schedule, is tied to an agent version. Updating the agent to a new model creates a new version, but the deployment remains on the old one. If the old version's model is then retired, the next scheduled run fails and the deployment stops starting sessions. Move the deployment to the new agent version before the retirement date.